**How do I get the Zoom Meeting SDK's DLLs next to my Windows executable without copying them by hand after every build?**

Use a Visual Studio post-build event. The partner-built Zoom plugin's Windows Meeting SDK skill, in Anthropic's knowledge-work-plugins repository, gives this command to copy the DLLs to the build output:

```cmd
xcopy /Y /D "$(SolutionDir)SDK\$(PlatformTarget)\bin\*.*" "$(OutDir)"
```

It copies everything in the SDK's `bin` folder, which holds the DLL files and dependencies, into `$(OutDir)`. To build and run, the skill has you open the solution in Visual Studio, select the x64 or x86 configuration, and press F5.